# How to set up an OAuth-protected MCP server in Python

This procedure uses the Model Context Protocol (MCP) Python SDK to build an HTTP server at `http://localhost:3000/mcp` that accepts only JWT access tokens signed with RS256.

**1. Install three packages.** You need the MCP Python SDK, HTTPX2, and PyJWT with its `crypto` extra, which RS256 requires.

```bash
pip install "mcp>=2.2" "httpx2>=2.5" "pyjwt[crypto]>=2.14"
```

**2. Import the SDK classes in `server.py`.** They come from three modules.

```python
from mcp.server import MCPServer
from mcp.server.auth.provider import AccessToken, TokenVerifier
from mcp.server.auth.settings import AuthSettings
```

**3. Create the server with a verifier and settings.** `JWTTokenVerifier` is a class that you write yourself as a subclass of `TokenVerifier`. `ISSUER` must be the exact `issuer` value from your authorization server's metadata.

```python
ISSUER = "https://auth.example.com"
MCP_SERVER_URL = "http://localhost:3000/mcp"

mcp = MCPServer(
    "Math",
    token_verifier=JWTTokenVerifier(),
    auth=AuthSettings.model_validate(
        {
            "issuer_url": ISSUER,
            "resource_server_url": MCP_SERVER_URL,
            "required_scopes": ["mcp:tools"],
            "validate_token_resource": True,
        }
    ),
)
```

**4. Register tools and choose the transport.** Tools use the `@mcp.tool()` decorator, and the server runs over Streamable HTTP on port 3000.

```python
@mcp.tool()
def add(a: float, b: float) -> float:
    """Add two numbers together."""
    return a + b


if __name__ == "__main__":
    mcp.run(transport="streamable-http", port=3000)
```

**5. Start it.**

```bash
python server.py
```

You don't write a route for the Protected Resource Metadata (PRM) document, which is where clients learn the server's authorization servers and supported scopes. The SDK generates the document from `AuthSettings` and, for this server, publishes it at `/.well-known/oauth-protected-resource/mcp`.

This OAuth flow is for HTTP-based transports. A server that uses the stdio transport should retrieve credentials from the environment instead.